**What the consent dialog in SEP-1024 protects against**

SEP-1024, "MCP Client Security Requirements for Local Server Installation," is a Final, Standards Track proposal for the Model Context Protocol (MCP), created on 2025-07-22. It concerns MCP clients that offer one-click setup of a local MCP server, meaning a flow in which the client runs a command on the user's own machine to install or configure the server. Under the proposal, such a client must show the exact, untruncated command with all arguments and a warning, and it must wait for explicit approval.

The proposal credits this control with four security benefits.

*Arbitrary code execution.* A harmful command embedded in a server configuration can no longer run silently, because nothing executes until the user approves it.

*Social engineering.* The dialog makes the user consciously review a command before it runs, so the label "MCP server" is no longer enough to get something executed.

*Supply chain attacks.* The commands that install a server become visible to the person installing it.

*Privilege escalation.* When a command asks for elevated privileges, the user can see that request and turn it down.

Each benefit has a limit, and SEP-1024 acknowledges that risks remain even with the controls in place. A user may read the warning and approve a malicious command anyway. An advanced attacker may write a command that looks legitimate to the person reviewing it.

SEP-1024 is kept as a historical record of the accepted design. Later protocol changes are not reflected in it, so the current MCP specification and its changelog are the authority on requirements.